Dozens of gardeners chat with a plant-care assistant at once, all served by a single Claude client in a Java server. To work out which traced call belongs to which chat, the developer has been matching timestamps against a log file.

OpenTelemetry tracing in the Anthropic Java SDK has a conversation ID for this, and it is a request option of one call. The ID is built with `OpenTelemetryRequestOptions`, wrapped in `RequestOptions`, and passed as the second argument of `client.messages().create(...)`.

```java
var message = client.messages().create(params, RequestOptions.builder()
    .openTelemetry(OpenTelemetryRequestOptions.builder().conversationId("conv_42").build())
    .build());
```

`client` is the shared Anthropic client, and `params` holds the message request. Since the ID travels with the individual call, the shared client stays as it is. The server passes the chat's own identifier in place of `"conv_42"` on each call it makes for that chat.